A Google Cloud project is the unit that separates trust levels for Claude Managed Agents (beta) on Claude Models on Google Cloud (Anthropic managed). The reason lies in Google Cloud IAM, the access control on that platform: each IAM role applies to all of a project's workspaces. Dividing one project into several workspaces therefore does not divide access. The guidance covers workloads and also vaults, the stores for credentials that sessions use. When either differs in trust level from another, place the two in different projects.